Sometimes migrating to Claude Opus 5.6 itself demands an edit, like a revised tool definition, in a conversation that is still open. When that edit would fail the prefix check on returned thinking blocks, two routes exist. One is to let the conversation end on its current model, leaving the migration changes out. The other has the API drop the failing blocks, so the request goes through minus their reasoning. That second route, `"drop_block"`, is a temporary measure, because dropping blocks can increase output tokens.